Workflows that reference `@v1` receive every release of Claude Code Action straight away, which leaves them a single warning that something may break. The test for giving that warning is whether a workflow working today could, after upgrading and without any edit of its own, fail or act differently. When a pull request meets that test, the CONTRIBUTING.md of anthropics/claude-code-action tells the contributor to apply the `breaking-change` label.